Two layers of keys stand between an organization and the data Anthropic stores for it once the organization supplies its own key. The inner layer consists of Anthropic's data keys, and they do the actual encrypting and decrypting of content. The outer layer is the organization's key, whose job is to wrap the inner keys rather than the content. Protecting keys with another key in this manner is envelope encryption, the design behind Anthropic's customer-managed encryption keys (CMEK).